**My newest plugin release only supports certain Claude Code versions, and some of my users fall outside them. Are they simply cut off now?**

You can keep serving them with an older release. A plugin's `engines` range, set in `plugin.json`, says which Claude Code versions a release supports. For users outside your newest release's range, tag an earlier release in git that does support their version.

Those users can then get the earlier release in two situations: when they install the plugin from your marketplace, or when they update from a lower version of the plugin. One condition applies on their side: they need Claude Code v2.1.323 or later. Your tags and marketplace entry also have to be set up so that Claude Code can find the release.